**How does the social-content-engine skill handle a grid or carousel with several products in it?**

Product grids and carousels have one image slot per product, so Anthropic's social-content-engine skill (small-business plugin) has Claude list each slot separately and tie it to a specific product before generating anything. The skill's Shopify reference illustrates the mapping like this:

```
Slot Product1_Image → "18k BTU Mini-Split"  → asset_id confirmed
Slot Product2_Image → "Smart Thermostat"    → asset_id confirmed
Slot Product3_Image → —                     → MISSING, ask the owner
```

Filled slots carry a confirmed asset_id, the ID returned when the image was uploaded to Canva. A slot with no product is marked missing, and Claude asks the owner.